**Splitting a big job for Claude into ordered steps**

Developers working with the Claude API don't have to hand over an entire complex job in a single request. They can divide the job into smaller pieces, put those pieces in order, and send Claude one focused piece at a time, with later pieces building on earlier ones. This way of turning a large task into a series of sequential subtasks is called a chaining workflow, or workflow chaining.